A front-end developer at a furniture retailer likes having an AI agent edit her code, but she dislikes reading changes as scrolling terminal text. She also wants one task fixing the checkout page while another updates the product filters. Claude Code Desktop fits this way of working. It is the graphical version of Claude Code, running the same engine as the CLI, and it offers visual diff review, parallel sessions, an app preview, and computer use with a supported plan. She can run both tasks as separate sessions and inspect each change in the diff viewer. Local Desktop sessions read the same settings, `CLAUDE.md`, and `.mcp.json` files as the CLI and IDE extensions, so her project setup carries over. The trade-off is that scripting and the Agent SDK remain CLI-only.